**Finding a subagent's thread ID**

*Need a thread ID for a subagent, Python SDK, Claude Managed Agents. All I have is the session.*

List the session's threads and check `parent_thread_id`. In a multiagent session (Managed Agents is in beta), that field is null on the primary thread and non-null on child threads:

```python
child_thread = next(
    thread
    for thread in client.beta.sessions.threads.list(session.id)
    if thread.parent_thread_id is not None
)
```

This picks the first child thread in the listing, and `child_thread.id` is the ID to use when opening that thread's event stream. You need that stream to watch the subagent's text as it is generated, because the session-level stream previews only the primary thread.